The Blender connector is built on the Model Context Protocol (MCP), an open standard. It works with MCP clients other than Claude Desktop, and Claude Code is one of them. For setup outside Claude Desktop, the places to look are Blender's MCP server documentation and the Claude Code MCP guide.